Two tools are planned at a chain of veterinary clinics on Claude Enterprise. One is a wall screen in head office that shows staff caps and who has asked for more. The other is a back-office worker that changes caps and answers those appeals. The developer wants the screen's credential to be unable to change anything.

Scopes on the Spend Limits API allow this split. The API needs an Enterprise Admin API key, which the primary owner creates in claude.ai and assigns scopes to. Retrieving a spend limit and listing or retrieving increase requests need `read:spend_limits`, so the screen's key needs only that scope. Setting or deleting a per-user override and approving or denying an increase request need `write:spend_limits`. A worker that lists requests before acting on them needs both scopes. The API serves Claude Enterprise organizations only, not Claude Console organizations.